Three requests land on the desk of a developer who maintains irrigation control software for greenhouses. A new hire wants an agent to explain how the valve scheduler works. A senior engineer wants an agent to tidy the sensor module and leave the result where colleagues can inspect it. An agronomist wants an agent to look at a folder of soil readings exported from a spreadsheet.

With self-hosted Claude Managed Agents, the first two call for a Git repository attached to the session. Repositories fit when an agent should review code or answer questions about it, and when its changes should arrive on a branch that the team can review. The soil readings aren't in a repository, so the developer handles them differently, by moving the data in and out of the session.